# Two problems beyond execution: AirOps on agents for content marketing

In the description of its Code w/ Claude 2026 session, AirOps separates one problem that it regards as settled from two that it regards as harder. The settled one is execution. "Claude solved execution," the description says, without naming a model version. The harder two surface when agents are shipped into a specialized professional workflow, and content marketing is the example given.

| | First problem | Second problem |
|---|---|---|
| AirOps' wording | "making agents fit the workflow marketers already run" | "engineering a harness that clears the enterprise quality bar" |
| What has to measure up | The agents | The harness, meaning the system engineered around the model |
| What it is measured against | An existing workflow | The enterprise quality bar |

The first problem concerns fit: marketers already have a way of working, and the agents have to suit it. The second concerns quality, and AirOps frames it as engineering work.

AirOps ties its tooling to the standard in the second problem. The company said that Claude Managed Agents and the Claude Agent SDK allowed it to iterate quickly enough to reach the enterprise quality bar. Those two are also the base on which AirOps built AirOps Next, which comprises Quill, Playbooks and Inbox.